Moving your own Claude traffic just once is the reason to put it in a separate organization if you offer zero data retention (ZDR) to customers and intend to adopt Enterprise Frontier Safeguards. Because Legacy ZDR might be missing from a new organization at the start, talk through its setup with your Anthropic account team first and create it afterward. Without plans for Enterprise Frontier Safeguards, your usage stays apart from the eligible and ineligible customer groups in a third workspace, account, project, or subscription.